# Decision guide: block, skip, expire, or erase Claude Code transcripts

Claude Code saves session transcripts unencrypted. The right control depends on whether the data exists yet and on how the session runs.

**Do you want credential files never to be read?** Write permission rules that deny reads of those files.

**Do you want an interactive session to write no transcript?** Set the `CLAUDE_CODE_SKIP_PROMPT_HISTORY` environment variable. It also applies to `-p` and Agent SDK sessions, and it turns off prompt history along with transcripts.

**Is it a `claude -p` run?** Either set that variable or pass `--no-session-persistence`, a flag for `-p` sessions.

**Is it an application on the TypeScript Agent SDK?** Set the `persistSession` option to `false`, or use the environment variable.

Whichever way you skip transcripts, expect a few session files to reach the disk anyway. Debug logs are one case, for as long as debug logging is on.

**Do you want transcripts saved, but kept for a shorter time?** Reduce `cleanupPeriodDays`. For sessions in Claude Desktop's Code tab, whose transcripts have no age limit by default, use `desktopSessionCleanupPeriodDays` after confirming that you meet its version requirement.

**Do you want one project's existing data gone now?** Run `claude purge` with the project's path. It takes more than transcripts: the project's auto memory under `~/.claude/projects/` goes too, along with per-session `tasks/`, `debug/`, and `file-history/` entries, the project's prompt lines in `history.jsonl`, and its `~/.claude.json` entry for trust, history, and MCP servers.